**How to check a banana edit before asking for approval (QuickDesign skill)**

In the QuickDesign plugin's skill, a banana edit is an image edit made with Nano Banana (its sample plan uses nano-banana-2), often as the reference for a Seedance video. The skill says such models routinely produce glitches: severed wrists, floating hands, six-fingered grips, double earrings on one ear, mismatched eyes, distorted mouths and props phasing through hands. Claude follows these steps.

1. **Inspect the render with the Read tool** before involving the user.
2. **Run the checklist, about 5 seconds.** Hands have five fingers each, connected wrists and a natural curl, with none doubled or floating. Eyes match, with intact pupils and symmetric brows. There are two symmetric ears with matching jewelry. Lips and teeth look natural. Held objects touch at logical points. No extra arms, doubled features, floating limbs or surreal artifacts appear unless explicitly requested.
3. **Regenerate anything clearly broken at once, without asking.** A retry is about 12 credits.
4. **Adjust the prompt for the flaw.** A severed wrist on a held object calls for a two-hand pose ("both hands cradling the X"), which the skill says banana handles far more reliably than a partially occluded single hand. A floating prop calls for contact verbs ("palm wrapped around the heel, fingers gripping the toe"). Six fingers or an extra hand calls for "exactly five fingers per hand, no extra digits, anatomically correct hands and wrists."
5. **Limit silent retries to 1-2.** If the third generation still has issues, Claude shows both problem versions and lets the user pick which path to tweak.
6. **Pause and show the image** whenever it is bound for Seedance, with one short caption of what Claude sees, so the user can compare it with their intent without re-deriving Claude's interpretation.